**What should I measure in my logs before picking a prompt cache lifetime for Claude?**

*I have prompt sizes, session lengths and request timestamps. Not sure which one matters.*

The timestamps. Group together the requests that share the same prefix (the identical leading part of the prompt that gets cached), then compute the interval from one request's start to the next one's start. That start-to-start gap selects the TTL, meaning the entry's time-to-live:

- **Under 5 minutes:** use the 5-minute TTL, which every request refreshes.
- **5 to 60 minutes:** use the 1-hour TTL. On Claude Fable 5.2, Claude Fable 5.1 and their Mythos counterparts, a `max_tokens: 0` keep-alive request on the 5-minute TTL is usually cheaper.
- **Over an hour:** neither TTL helps directly, so re-warm on a schedule or accept the cold miss.